Setting up a fresh laptop before a client visit, a freelance developer named Rafael can't find the message where a friend sent him an install link for Claude's editor add-on. His editor is already open, and he would rather not dig through old chats.

No link is required. The Claude Code extension can be installed from inside the editor: Rafael opens the Extensions view, searches for "Claude Code", and installs it from there. Searching the Extensions view is an alternative to the direct links for VS Code and Cursor, which point to `anthropic.claude-code`. The listings come from an extension marketplace, third-party software that Anthropic doesn't endorse, maintain, or audit. With the extension in place, he opens Claude Code, signs in, and has a chat panel next to his files.